The owner of a gym-analytics product wants weekly membership reports to follow a house pattern. Some clients want charts and others do not, so a frozen script is too stiff, while a loose paragraph of prose fails to capture the pattern.

An Agent Skill can use medium-freedom instructions here: pseudocode or scripts with parameters. This level of specificity fits when a preferred pattern exists, some variation is acceptable, and configuration affects behavior. The Skill's instruction file, `SKILL.md`, can carry a Python template:

````markdown
## Generate report

Use this template and customize as needed:

```python
def generate_report(data, format="markdown", include_charts=True):
    # Process data
    # Generate output in specified format
    # Optionally include visualizations
```
````

The function's outline records the preferred pattern. The `format` and `include_charts` parameters mark where reports may vary, and the line about customizing tells Claude that adjustment is allowed.